For the internal wiki of a furniture-assembly helper app, a developer drafts this sentence: "Since we hold the encryption key, every record on Claude Platform is encrypted with it, without exception." A reviewer flags the last two words.

The reviewer is right. Customer-managed encryption keys (CMEK) on Claude Platform encrypt data such as message content and files with the customer's key, but one exception concerns preserved records. Anthropic can preserve specific records in three narrow cases, even with CMEK enabled, and those records are encrypted with Anthropic's key instead of the customer's.

A corrected wiki entry would name preserved records as an exception. It should also mention other data that stays under Anthropic's key, such as audit logs, the Activity Feed, data written before the key took effect, and account data for users in the organization.